**Decision guide: which requests are safe while a Managed Agents workflow run is open**

In Claude Managed Agents (beta), a dynamic workflow run is work that the agent distributes over threads in a session. Paused runs still count as open. Use these cases to decide what to send.

**You want to change the session's `agent`.** Wait. `sessions.update()` answers 400 with `workflow_run_open` until every run has ended. Sending `user.interrupt` first changes nothing, because interrupts don't end runs. Ask the agent to stop its runs, or wait for all `workflow_run.status_ended` events.

**You want to archive or delete the session.** Hold off if any run's work still matters. The server may accept the request and end the run, or may return a 400 whose `error.details.error_code` can be `"workflow_run_open"`, even when the session reports `idle`. End the runs first, keeping in mind that a paused one might not end unaided, and send the request when the session is `idle`.

**A run's thread is waiting on a tool call.** Answer it. Custom tools, tool confirmations and sandbox tools on a self-hosted sandbox surface on the primary thread's stream, which is the session-level event stream. `session_thread_id` on the event tells you which thread asked. Your answer carries the `tool_use_id` or `custom_tool_use_id` alone.

**The thread or run has already finished.** The waiting call is void and the server records no result for it. The two kinds of late reply behave differently:

| Late reply | Response | Meaning |
|---|---|---|
| Tool result | Can be 400 | The call is void |
| Tool confirmation | 200 | No proof that the tool ran |